Devices and drugs call for different intake questions, so the type of intervention has to be known first when a new clinical trial protocol is set up. The user is given a two-way choice: option 1 is Medical Device and option 2 is Drug/Pharmaceutical. Claude is told to ask this as the opening question in Step 1 of the Clinical Trial Initialization Skill, which belongs to the clinical-trial-protocol skill in Anthropic's anthropics/healthcare GitHub repository.